**`best_effort` still returns some 400 errors**

`best_effort` is the fallback credit (beta) redemption mode on Claude Platform that usually serves a retry when its credit token fails. Continued responses, where the retry sends the refused output back for another model to continue, are an exception. If the token on such a retry fails, `best_effort` returns a 400 error on models that reject prefill, and `strict` mode returns a 400 error as well. Continuing a request that can't be continued is a 400 error in both modes. For that reason the `continuation_excluded` value of `reason` is never returned.